# Choosing an AWS or Google Cloud offering when you need Anthropic SDK traces

Claude is reachable through more than one offering on AWS and on Google Cloud, and the similar names hide a difference in OpenTelemetry coverage. This guide concerns SDK tracing, in which the Anthropic SDK emits a span in your application for each request that it sends.

**Does your application call only the Messages API?** Tracing does not constrain the choice. Every AWS and Google Cloud offering named below supports SDK tracing for the Messages API with all models, and so do the Claude API and Microsoft Foundry.

**Does it use Managed Agents on AWS?** Choose Claude Platform on AWS, where SDK tracing is available for both the Messages API and Managed Agents. Amazon Bedrock and Amazon Bedrock (bedrock-runtime) have only the Messages API listed.

**Does it use Managed Agents on Google Cloud?** Check the words in parentheses. Claude Models on Google Cloud (Anthropic managed) has both APIs listed, while Claude Models on Google Cloud (Google managed) has the Messages API only.

**Is it tied to neither cloud?** The Claude API is the third platform with SDK tracing for both APIs, again with all models.

Know what the Managed Agents coverage gives you before deciding. SDK tracing records the requests that your own code makes, for example an event sent to a session. The session itself, along with the agent's model requests and the tools that the API runs, is covered by a separate feature called API tracing.